A lawyer who has just joined a manufacturer's legal department handles acquisitions and keeps the records for its subsidiaries, but has nothing to do with board meetings. She wants a drafting assistant that fits that mix without making her set up areas she never touches.

The Corporate Counsel Plugin, named `corporate-legal` in Anthropic's claude-for-legal GitHub repository, is built in parts for this reason. It provides in-house corporate counsel workflows across four practice areas, which it calls modules: M&A deals, board and corporate secretary, public company governance, and entity management. Users activate only the modules that apply to their role. This lawyer would turn on M&A and entity management and leave the other two off. The plugin's setup interview is modular too: it asks targeted questions for each active area and writes only the relevant sections to her practice profile.